A request that reads the Plugins held by a Claude Tag Bundle can carry a version string in one header and an array of AnthropicBeta values in another. Both headers are marked optional on the Claude API's beta Get Bundle Plugins endpoint. The version string, for example `2026-10-21`, belongs in `anthropic-version`. The array of AnthropicBeta values, for example the value `experimental-claude-tag-2026-10-21`, belongs in `anthropic-beta`.